A developer's icon-design bot asks Claude for vector graphics, which come back as markup inside code fences. To check each eval case, he copies the markup into a scratch file and opens it in a browser. He is about to write a script that extracts the blocks automatically.

No script is needed with the full report viewer of the Claude API eval hill-climbing workflow. Fenced blocks marked `html`, `svg` or `json` in an assistant turn's `content` get a "> Render" toggle automatically. The runner just saves the trace, the verbatim conversation, as usual:

````json
{"role":"assistant","content":"Here is the icon:\n```svg\n<svg>...</svg>\n```"}
````

Two conditions apply. The toggle belongs to the full viewer, since the lite report renders no artifacts and only links trace files. Also, when a turn has its own `attachments` list, the viewer suppresses the toggle for fenced blocks in that turn's text.